# Meeting minutes: extended thinking across four services

**Topic.** Four services call the Claude API with extended thinking, that is, `thinking.type` set to `"enabled"` plus `budget_tokens`. The team decided which ones switch to adaptive thinking (`thinking.type` `"adaptive"`, depth set by `output_config.effort`).

**Report writer, Claude Opus 4.6.** Requests succeed today. Extended thinking is deprecated on Claude Opus 4.6, as it is on Claude Sonnet 4.6. Decision: migrate this service.

**Research assistant, moving to Claude Opus 5.6.** A trial with the current request returned a 400 error. That was expected, since Claude 4.7 and later models do not accept `"enabled"`. Decision: ship the model change and the `"adaptive"` type together. The assistant shows thinking to its users, and Claude 4.7 and later models return empty thinking text until `display` is set to `"summarized"`. That setting joins the same release.

**Ticket classifier, Claude Haiku 4.5.** No change for now. Extended thinking is the only thinking mode on this model, so `budget_tokens` stays. For a future upgrade, the team noted a difference in context handling: Claude Haiku 4.5 strips earlier thinking blocks, while Claude 4.6 and later models keep them and bill them as input.

**Legacy planner, Claude Opus 4.5.** This model also has extended thinking only, so its budget stays too. Claude Opus 4.5 is deprecated, and `budget_tokens` comes out when the planner moves to a model that has adaptive thinking.

**Action.** The cleanup script that deletes `budget_tokens` must skip the classifier and the planner.